**Retiring a runner before its host stops**

If the host of a Claude Code self-hosted runner will stop at a known point, the runner's retire time must fall early enough ahead of it. Add up the time typical turns take to finish, the wait for background tasks, and the number in the `This runner needs up to` startup line; leave at least that much room. Work the time out fresh on every launch, for instance `date +%s` plus the lifetime you intend, and pass it as `--retire-at`. Runners execute cloud sessions for self-hosted environments (public beta, Team and Enterprise plans).